The assumptions that went into writing a piece of code can color a judgment on whether it works. One way around that is to run the last check in a fresh context window, after the Claude Code session believes it has finished. Anthropic's AI-native SDLC playbook (August 21, 2026) calls this arrangement a verifier subagent. It keeps the term separate from the feedback loop, which is not confined to the end of a task and instead repeats throughout, as often as the work calls for.